Finding out whether someone has already published an MCP server for a plant's system is Claude's job and is not handed to the customer. Using the tools available in the session, Claude is told to look through public MCP registries and the vendor's community, labelling any results community and unverified. A session without a search tool does not stall the work: the rung is marked not checked, the missing tool is given as the reason, and the next rung is taken up within that turn. These instructions govern Tier 2, the community or third-party MCP rung, of the access ladder in the custom-connector skill of the Claude for Manufacturing plugin.